An IT administrator at a game studio, Ravi, looks after a mixed fleet. The artists who script tools use Macs, the gameplay programmers use Windows PCs, and the build engineers run Linux. He doesn't want to approve a coding assistant that only a third of the staff can install.

Claude Code covers all three groups. Anthropic's terminal-based coding assistant works on macOS, Windows and Linux. On Windows there are two options: it runs natively, or it runs inside WSL, the Linux environment for Windows. The programmers who already keep their projects in WSL can use Claude Code there, and those who don't are not required to adopt WSL first. On any of these systems, a person installs Claude Code by following Step 1 of the Claude Code quickstart, then runs `claude` in a terminal and logs in.